**The runner deleted the clone I supplied**

*So this surprised me. We're behind a self-hosted Agent Proxy, and I raised `--drain-grace-sec` so runners take another session. When the second session started, my clone and some untracked work were gone!*

That's expected for this combination. A Claude Code self-hosted runner (public beta on Team and Enterprise plans) behind a self-hosted Agent Proxy, without `--use-anthropic-git-proxy`, at `--capacity 1` with `--drain-grace-sec` above its default of `0`, deletes an HTTPS clone in `--base-dir` when the next session starts. Untracked files and a clone you supplied go too, and it clones again through the proxy. Have sessions push their work before ending. To keep your clone, move it outside `--base-dir` and pass its path:

```
--repository-folder acme/api=/volumes/warm/api
```